**Why a developer in many groups can vanish from a group's spend total**

One developer's `attributionProject` setting in Claude Code may look correct while the Claude apps gateway still marks their `spend.metered` events with `billing_group_ignored: true`, meaning the identity provider didn't send the named group. Count that person's group memberships. Above 200, groups are omitted if the identity provider is Microsoft Entra ID. The remedy has two parts: have Entra send a smaller number of groups, and retain every group that your settings refer to. Gateway replicas and developer machines need v2.1.327 or later for per-group spend logging.